An Admin at an architecture practice on the Team plan has been asked to bring the whole firm's work off claude.ai/design, but he can't find any option that reaches his colleagues' projects.

His role is the reason. The organization-wide move from standalone Claude Design, called "Move everything," can be started only by an Owner or the Primary Owner. On Team and Enterprise plans, those roles see three choices when moving from the Artifacts page in Claude. "Choose projects" and "Move all your projects" cover only what they own. "Move everything" covers the whole organization's projects, templates, and design systems, and it reads "Move what's left" if an earlier move of everything left items behind. An Owner who doesn't see it should check that Claude Design and Artifacts are both on in Organization settings.